**List Session Threads (Managed Agents API, Amazon Bedrock, beta)**

List Session Threads is an endpoint in the beta Managed Agents API for Amazon Bedrock. It uses the `GET` method and lists the threads of one session, which the caller identifies with the `session_id` path parameter:

```
GET /anthropic/v1/sessions/{session_id}/threads
```

The path ends at `/threads` and contains no `thread_id`. That sets it apart from Get Session Thread, which adds `/{thread_id}` to the same path to retrieve a single thread.